**When a Claude for Government profile does not reach Claude Desktop**

An undelivered configuration profile, a misspelled key name, a value stored in the wrong location or with the wrong registry type, and an app left running through a profile change all end the same way: Claude Desktop never receives its Claude for Government configuration. The user then sees no **Sign in with your organization** option, only the claude.ai sign-in screen. IT administrators should confirm in their management console that the profile was delivered, read the app's diagnostic report to see what it actually picked up, and finish by quitting the app completely and opening it again.